**Q: I seeded the Research Desk workshop last night. Clicking Create your agent and Staff the desk again on stage is harmless, isn't it? I'd like people to see those buttons used.**

It has a cost. The presenter notes for Anthropic's Research Desk workshop (`anthropics/cwc-workshops`, built on Claude Managed Agents) warn against clicking either button after prep. Re-running them works, but it creates duplicate resources and a fresh memory store, which orphans the notes you seeded.

Your agent already exists from prep. In Act 2, open the head-of-research agent in the Claude Console and show its versions instead. Act 6 follows the same logic: the deployment from prep still points at the same resources, so click **Run now** on it rather than creating a second one.